The cache probe stands in for usage history that a Claude API project does not have yet. It is a throwaway script that takes one representative request, sends it two times, and inspects the usage that each response reports. Prompt caching is judged from usage numbers rather than from code review, so a project without past numbers uses the probe to produce a pair of its own. Both requests spend real tokens, and they may execute the project's tools.